**Retiring a supplied token for an MCP server**

An old secret for an MCP server may remain stored if its vault credential is merely archived, so the credential should be deleted. The secret itself gets revoked by whoever issued it, at the point when nothing uses it anymore. A team does this after moving an agent in self-hosted Claude Managed Agents from that earlier credential to a `wag` credential, the type used by the workload authorization grants beta.